**Foreground and background work after launch: a comparison**

Once an agent goes live, Anthropic's launch-your-agent skill splits activity between what runs on Claude Managed Agents and what Claude does in the Claude Code conversation. Three moments show the split.

**The launch.** The model is settled only now: the skill takes the newest Opus-class model and displays its full slug from then on. On the platform, objects are created as environment → agent → session → outcome kickoff, with eval case 1 (the first test case) as input. In the conversation, Claude watches the stream and passes along the Console link for the API key's workspace.

**The v0 run.** The session does its work on the platform. Claude meanwhile edits `agent-overview.html` in place by turning the status pill to live, adding IDs as Console links and appending a run-log row. It also drafts NEXT-DIRECTIONS, the plan for later versions, and seeds the memory store when one was planned.

**The passing version.** After a version passes, `run-evals.sh` sends the held-back eval cases to that winner as parallel background tasks, and Claude keeps talking with the founder.

Between the last two moments sits the grade-and-iterate loop. The verdict and outputs are compared with the rubric and with case 1's known-good answer, the next move is picked via AskUserQuestion, and a single change is made before a new kickoff.

| Change | Consequence |
|---|---|
| Rubric edit | Free |
| System prompt or tool change | New agent version (v2) |